**Measured posture (ip-legal cease-desist skill)**

Measured is the enforcement posture under which the ip-legal plugin's cease-desist skill, from Anthropic's claude-for-legal repository, calls for a firm but professional cease-and-desist letter. The deadline is the standard one, 14–30 days. Consequences of non-compliance are noted "without theatrics", and the letter stays open to discussion if the recipient responds. The other two postures that a practice profile can set as its default are aggressive and conservative.